Claude Tag works in three kinds of places across a Slack workspace where Claude is a member. A DM is a conversation between one person and Claude. A public channel is open to anyone on the team. A private channel is meant for a specific group of people. Claude can be worked with in any of the three.